**Computer use does not give Claude direct control**

Computer use in Claude operates through requests, not through direct control of a machine. When Claude decides to interact with the computer, it sends a tool use request just as it would for any other tool. The developer's server receives the request and executes the corresponding action, whether that is clicking a button, typing text or taking a screenshot.